Yuki builds a link checker for a university library website. The agent collects page addresses over a long run, and she wants them kept when the conversation is condensed.

The Anthropic Python SDK tool runner lets her steer the summary. Under the `compact-2026-09-04` beta, which she passes as `betas=["compact-2026-09-04"]` to `client.beta.messages.tool_runner()`, compaction replaces earlier messages with a summary. `compact_before_next_turn()` takes the same config as the `compaction` param of `messages.create()`, so it accepts her own summarization instructions:

```py
runner.compact_before_next_turn({"type": "summarize", "instructions": "Keep the page URLs found so far."})
```

The call schedules the compaction for after the current turn. Calling the method again before that compaction runs replaces the pending one. If two branches of Yuki's loop each call it with different instructions during the same turn, the later config is the one used.